# The Zoom Meeting SDK Skill for iOS

The anthropics/knowledge-work-plugins repository on GitHub includes a partner-built Zoom plugin, a Claude plugin for planning, building and debugging Zoom integrations. One of its skills is `zoom-meeting-sdk-ios`, defined in the file `partner-built/zoom-plugin/skills/meeting-sdk/ios/SKILL.md`. The skill is meant for developers who build native iOS apps and want Zoom meeting capabilities embedded in them through the Zoom Meeting SDK.

The file opens with a block of front matter, the metadata that names the skill, describes its scope and lists its trigger phrases:

```yaml
name: zoom-meeting-sdk-ios
description: |
  Zoom Meeting SDK for iOS native apps. Use when embedding Zoom meetings in iOS with
  default/custom UI, PKCE + SDK auth, host start with ZAK, and mobile lifecycle handling.
user-invocable: false
triggers:
  - "meeting sdk ios"
  - "zoom ios sdk"
  - "mobilertc ios"
  - "ios default ui"
  - "ios custom ui"
  - "join meeting ios"
  - "start meeting ios"
```

The description names four areas of work. The first is the meeting interface, which can be the default UI or a custom UI. The second is authentication, where PKCE is paired with SDK authentication. The third is starting a meeting as its host with a ZAK, and the fourth is handling the mobile lifecycle.

Below the description, the `user-invocable` field is set to `false`, and seven trigger phrases follow. Three of them refer to the SDK itself, two refer to the choice between default and custom UI, and two refer to joining or starting a meeting. Every one of the seven contains the word "ios".